Tomás, a linguistics graduate student, wants Claude to label a large pile of interview excerpts without babysitting each call. He has an empty Jupyter notebook and doesn't know what to install first.

His task suits the Message Batches API, which handles large volumes of Messages requests asynchronously at 50% lower cost. The Claude Cookbook's batch processing tutorial, published October 8, 2024, prepares a Python environment for it in a few lines. Tomás installs the Anthropic SDK with `pip install anthropic` (written `%pip install anthropic` in a notebook cell) and then runs:

```python
import time
import anthropic

client = anthropic.Anthropic()
MODEL_NAME = "claude-sonnet-5-5"
```

The `client` object makes the batch calls later on. The `time` module supplies `time.sleep`, which pauses between status checks. `MODEL_NAME` stores the model identifier, `claude-sonnet-5-5`, so that every request in the batch can refer to one constant.